Nobody at a photo printing startup can agree on which systems the planned chat assistant must connect to. One developer wants order lookup, another wants only the FAQ, and the meeting keeps stalling.

Before building a support chatbot with Claude on Claude Platform, Anthropic recommends outlining an ideal customer interaction that defines how and when the customer interacts with Claude. That outline helps determine the technical requirements of the solution.

The team drafts it turn by turn. The customer opens the chat and Claude greets them. The customer asks about canvas sizes and Claude answers with links. The customer wants a bulk price and Claude requests a pricing tool. The last turn shows that a tool connection is needed.

Writing the actual words of each turn also helps, because it gives a sense of the ideal tone, response length and level of detail.